While setting up Claude for the staff of a regional library system, an IT administrator named Tomas heard a worry from a colleague: if a letter arrives at Anthropic on official letterhead asking for user information, does the company just comply?

Anthropic's policy for governmental requests answers this directly. Anthropic evaluates each request to ensure that it is legally valid. The check applies to every government request for user information, and a request that is overly broad or vague may be rejected.

Tomas can explain the rest in a sentence or two. Anthropic discloses customer or end-user information to governments only in accordance with valid legal process, for example a validly issued subpoena or warrant. The exception is an emergency that Anthropic believes may result in imminent physical harm or death, where prompt disclosure may avert it.